Idiolect, a Claude marketplace plugin for writing in the user's own voice, has a free level and a Pro tier. According to its listing, capturing a voice, getting a voice card and scoring text are all free. Full ghostwriting is unlocked by Pro.